**Q: My plan is to add the wait tool to `tools` only when one of my tool calls turns out to be slow. That's the recommended way, right?**

No. In the Claude beta Messages API, the wait tool (`BetaWaitTool20261101`), which the model calls when it has nothing to do until a running tool call has a result, should be declared from the first request of a conversation. Declaring it up front means that `tools` does not change midway.

There is also a point at which the declaration becomes mandatory. Once `messages` holds a `tool_result` whose `status` is `running`, or a later result for the same call, the request must declare the wait tool. Including it from the first request satisfies both the recommendation and that requirement.